A paralegal building a cite-check list has a draft with dozens of citations and needs to know where each one originated. Some came from a database, and some were handed over by the partner.

The brief-section-drafter skill, in the litigation-legal plugin of Anthropic's claude-for-legal repository, tells Claude to tag every citation in a draft with where it came from:

- `[Westlaw]`, `[CourtListener]`, `[Trellis]`, `[Descrybe]`, or the MCP tool name, for citations retrieved from a legal research connector
- `[web search — verify]` for web-search citations
- `[model knowledge — verify]` for citations recalled from training data
- `[user provided]` for citations the partner or senior associate supplied

With these tags, the paralegal can sort the list by origin. The skill says citations tagged `verify` carry higher fabrication risk than tool-retrieved ones and should be checked first.